**Does the ZDR eligibility rule reach every Claude model?**

No, it reaches only certain models, so a company that offers zero data retention (ZDR) to its customers on Claude Platform needs to know whether the models it uses are among them. Where a model is covered, the company's customers, called end customers, fall into two groups. Eligible ones can be offered ZDR, and the rest must be kept on standard data retention. The end-customer eligibility check decides who belongs in which group.